**I'm new to this. If I ask the Slack plugin to summarize a channel, what should I expect to find in the result?**

The `summarize-channel` command, which ships with the partner-built Slack plugin in anthropics/knowledge-work-plugins, asks Claude for a concise summary organized by topic or theme. It lists four things that the summary should include:

- An overview of the main topics discussed
- Key decisions or action items mentioned
- Notable announcements or updates
- Active threads and their conclusions (if any)

The "if any" on the last item allows for cases where there is nothing of that kind to report. Because the organizing principle is topic or theme, related points are meant to appear together in the summary.